**Q: I'm new to the Zoom Meeting SDK on Windows. How does my app get told when something happens with AI Companion's question-and-answer feature?**

That feature is called AI Query: users ask about meeting content and receive AI-generated answers. The Windows AI Companion example in the partner-built Zoom plugin (in the anthropics/knowledge-work-plugins repository) handles its events with a listener class. You subclass `IMeetingAICompanionQueryHelperEvent`, override its callbacks, create an instance, and pass that instance's address to `SetEvent` on the `IMeetingAICompanionQueryHelper`.

```cpp
class AIQueryEventHandler : public IMeetingAICompanionQueryHelperEvent {
public:
    void onQueryStateNotSupported() override {
        // Meeting doesn't support AI query
    }
    // ... remaining callbacks
};

AIQueryEventHandler queryHandler;
queryHelper->SetEvent(&queryHandler);
```

Here `queryHelper` is the pointer returned by `GetMeetingAICompanionQueryHelper()` on the `IMeetingAICompanionController`.